**Installed, no errors, and nothing under `/`**

Kofi packaged his newsroom's style checks as a Claude Code plugin. The `/plugin` panel lists it under **Installed** with no errors, yet typing `/` offers none of its skills. To keep things tidy, he had put every folder next to the manifest, inside `.claude-plugin/`.

That placement is the cause. Claude Code loads skills from `skills/` at the plugin root and commands from `commands/` at the plugin root. Only `plugin.json` belongs inside `.claude-plugin/`, and a `skills/` directory in there isn't scanned. The working layout is:

```text
my-plugin/.claude-plugin/plugin.json
my-plugin/skills/
my-plugin/commands/
```

Kofi moves both directories up to the plugin root and runs this in his session:

```text
/reload-plugins
```

Afterward, the plugin's details pane in `/plugin` lists the skills, and typing `/` offers them.